The Compliance API returns Claude Cowork sessions that ran on members' computers for organizations that have enabled HIPAA and turned the Compliance API on. In those organizations, Anthropic captures the local sessions so that the organization can retrieve them. The API returns sessions from the most recent 30 days. If the organization's retention period is shorter than 30 days, it returns sessions from that period instead. This covers organizations where Chat and Cowork are separate options.